A subagent's thread in Claude Managed Agents (beta), the session thread in which a delegated agent works, lasts until you archive it, and the session's agent can send it follow-up messages up to that point. Threads of a workflow run, the background execution of an agent-written program that runs many agents, behave differently. The agent has no way to message them with follow-ups, and the server archives every one by the end of its run.